An ordinary answer from Amazon Bedrock can serve as proof of zero data retention (ZDR) support for a model, provided it arrives after the account's retention mode is `none`. You rely on this for models that the `bedrock-mantle` request "Check a model's effective mode and allowed modes" couldn't find. The likely explanation for such a gap is that Bedrock offers the model only on its other endpoint, `bedrock-runtime`, so a test request takes the place of the `allowed_modes` lookup.